The lockfile of a genealogy record summarizer says the Claude client library was upgraded, yet the developer suspects that his terminal still runs an older install. He has been scrolling through folders of installed packages to find out.

For the `anthropic` Python SDK 1.x, one line run in the project's environment answers the question:

```bash
python -c "import anthropic, httpx2; print(anthropic.__version__)"
```

The command imports `anthropic` and `httpx2`, then prints the installed SDK version. `httpx2` is in the import list because 1.x moved its HTTP layer from `httpx` to that maintained fork. The check applies once 1.x is installed in the environment. If only the requirement was edited, run the install or lock command first. It examines the environment only, so the code still needs `python -m compileall -q <scope>`, plus the type checker if one is configured and tests that run without credentials.